A senior analyst mentoring juniors has a mental checklist for sound analysis and wants the team's agent held to something similar. Anthropic wrote its own list into the warehouse skill skeleton published in "How Anthropic enables self-service data analytics with Claude" on June 3, 2026. The Analysis Best Practices Guide, which Claude is told to follow during execution, has seven items:

1. Clarify the ask before querying.
2. Show the work, including filters, inclusions/exclusions and freshness.
3. Clarify denominators.
4. Consider sample bias.
5. Connect to business impact.
6. Run adversarial SQL review, in which a reviewer sub-agent checks every query.
7. Report with provenance, a closing footer that states where the answer came from.

The skeleton marks the sixth item MANDATORY. Anthropic presents the file as a guide to useful sections, not text to copy verbatim.